**Does a destination receive traces?**

A telemetry destination may be set not to receive traces, and in that case it still keeps its other settings. The Anthropic Terraform provider exposes this yes-or-no setting as a read-only Boolean, which is false for a destination that doesn't get traces. In the `anthropic_telemetry_destinations` data source, the attribute is found on each item at `items.traces.enabled`.

```
items.traces.enabled (Boolean)
```